Fatima is configuring the authorization server for an MCP server that manages a theatre's seating plans. She created a permission called `mcp:tools`, but her product displays it with extra text in front, and her server never finds a match. She also plans a second permission for rarely used admin actions.

These permissions are OAuth scopes. For MCP authorization, define a scope such as `mcp:tools` and make it available to the clients that will connect. Some products add a prefix to scope names. When that happens, use the full prefixed name everywhere `mcp:tools` would appear, including the server's required scope and its Protected Resource Metadata document:

```json
"scopes_supported": ["mcp:tools"]
```

With more than one scope defined, list only the scopes needed for basic use in `scopes_supported`. Fatima puts the full name of her everyday scope there and leaves the admin scope out.